Coinversa Pulse, a Claude marketplace plugin for Hyperliquid trading data, tracks every Hyperliquid wallet, according to its listing. It then groups traders by track record, with groups running from smart money and whales to what the listing calls "exit liquidity". The stated aim of this grouping is to let users see who is positioned where in a market, and not just the price.